**Q: New here. What email address should I use for our Anthropic service account, and who keeps its password?**

Neither exists. An Anthropic service account (`svac_...`) is a named, non-human identity that lives at the organization level, with no email, no password, and no Claude Console login. It is a principal, meaning the identity that requests act as. Both service account keys and federated tokens from Workload Identity Federation act as a service account.

Compare that with a workspace API key, which *is* a credential. A service account instead *has* credentials. Since each workload authenticates as a named service account, auditing which workloads acted as which service account is easier.